Forty minutes after an IT helpdesk team froze its troubleshooting agent, the agent's saved knowledge about known fixes has new entries in it. This is possible on a self-hosted Claude Managed Agents server, because a pause doesn't immediately cut off memory store writes. The token that a worker holds can go on writing for as long as an hour, even when the agent's `status.type` is already `paused`.

The team has two jobs. First, it carries out every step of the procedure for stopping the sandbox, not just part of it. Second, it audits the memory changes to learn what was written around and after the pause. The `paused` status reflects only what the server has recorded about the agent's own sessions.